**Try again** is the first thing to click when an export in Claude Desktop on third-party (3P) stops before it finishes and saves no file. An export is the zip file of chats, tasks, and other data that a user carries to a new device. If the second attempt also stops, the user asks an administrator to copy the data, which moves the application-data directory and related folders to the same paths on the new device.